The Claude Tag API (beta, Claude Enterprise only) manages Claude Tag Bundles, which can hold credentials that let Claude work with outside services from Slack. It can't change every Bundle, however. Some accept changes only in claude.ai, and the Bundle that an on-call setup attaches is among them.